Testers of an architecture-diagram critique tool report that it "freezes" since the upgrade. On Claude Opus 5.5, a short account of the model's reasoning scrolled past while they waited. On Claude Opus 5.6 the panel stays blank, then fills.

The tool requests thinking summaries with this setting:

```text
display: "summarized"
```

Timing is what changed. Claude Opus 5.5 streams each summary while the reasoning is under way. Claude Opus 5.6 returns each summary after the reasoning has ended, and the rest of the response still streams. The API raises no error for this. A streaming client for Claude Opus 5.6 should be updated for the wait in two respects: it shows progress so testers know work is happening, and it avoids timing out before the summary arrives.